A travel booking company lets Claude call its internal inventory service from Slack. After an outage, a developer hopes to recover the previous API token and the earlier URL path restrictions from the change history.

The Activity Feed can't supply either. For Claude Tag (API in beta, Claude Enterprise organizations only), the feed records credential events such as `ccr_agent_proxy_credential_updated` and rule events such as `ccr_agent_proxy_rule_updated`. A rule is a domain entry or the hosts and paths that get a Bundle credential. None of these events contains a secret, nor the text of any path prefix or path pattern.

A rule event does report `path_pattern_count`, the number of path patterns, so an edit to a pattern's wording won't be visible by comparing events. For the present text, the developer reads the domain entry or the credential. The paths of a read-only credential are visible only in claude.ai.